A pull request for a Claude-powered apartment-maintenance ticket router carries the title "Reduce cost: skip redundant tenant lookups." As evidence, the author attaches transcripts in which the lookups have indeed disappeared. No cost figures are included.

The reviewer should ask for them. A behavior change shows that the edit took effect, and it does not show that the edit saved money. New directive text is sent with every request, so it adds a cost of its own.

One measured case makes the gap concrete. A 650-character directive produced exactly the predicted behavior change, and cost still only tied, because the directive's per-request token mass canceled the saving.

The needed evidence is per-case cost on the router's eval with and without the directive, with the directive's tokens charged at the real cache-adjusted price. The difference must also exceed the noise measured from repeat runs of the unchanged configuration.